Greta, a restaurant's purchasing lead, silenced Claude in a supplier-pricing thread last week with `@Claude !mute`. Now she has a new question there and assumes she must send one message to switch Claude back on and a second to ask.

One message is enough. In Claude Tag, a muted thread is one where Claude has stopped replying, and it unmutes in either of two ways. Greta can send the command on its own:

```text
@Claude !unmute
```

Or she can @-mention Claude in the thread with a request, which unmutes it too:

```text
@Claude compare the two olive oil quotes above
```

If she only wants to check on Claude, `@Claude !status` leaves the thread muted. Unmuting requires the same access she would need to message Claude in that thread.